# How to read a failed message in Claude for Outlook

These steps apply when Claude for Outlook runs through Microsoft Foundry direct or an LLM gateway with `gateway_api_format: anthropic`, and the model ID it sends may have been refused.

1. **Copy the details.** Next to the error, select Copy error details or the copy icon, then paste into a text editor.
2. **Find three items.** `status` gives the HTTP status, `model` gives the model ID that Outlook sent, and the text under `Raw error` is the gateway's or cloud provider's own message.
3. **Match the status to the chat pane text.**
   - 400 opens with "Something went wrong with your request."
   - 401 opens with "Your organization's gateway didn't allow this request (HTTP 401)." or "Your organization's Foundry setup didn't allow this request (HTTP 401)."
   - 403 opens with "Access denied.", and a gateway's own message can follow.
   - 404 names the model and says it "isn't available in your organization's Claude setup. Ask your administrator to enable it."
4. **Hold off on logging out after a 401.** Some gateways answer 401 when a key or team isn't allowed to call the model. Logging out fixes nothing then, and it deletes saved Outlook conversations.
5. **Look for the model hint.** A 400, 401, or 403 can add: "If this keeps happening, tell your administrator that Claude for Outlook needs Opus 4.7 or later, or Sonnet 5 or later." All four errors can carry a Learn more link to Model availability. Either one means that Outlook holds a list of model IDs for the connection and accepts none of them. An error with neither can still have that cause.
6. **Hand it over.** If someone else manages the connection, send the copied text to the IT team.